**In a multiagent session, my advisor's thread shows up as terminated but my worker subagents never do, even after finishing. Bug?**

No bug: the two kinds of thread end differently in Claude Managed Agents. A subagent, an additional agent called by the one the session runs, goes `idle` when it finishes its work. Completing a task therefore does not produce the `session.thread_terminated` webhook. An advisor thread, opened when the session consults its advisor, does terminate once the consultation completes.

For subagents, the webhook to look at is `session.thread_idled`, which means an agent in the multiagent interaction is waiting for input. These webhooks are part of the Managed Agents beta.